A bike-share app stores tool outputs in a table keyed by function name. That works until Claude asks for dock availability at two stations in one response and the second answer overwrites the first.

The Claude API matches calls to results by identifier. Each `tool_use` block, which is Claude's request to run a tool, has three fields with separate jobs. `name` selects the tool. `input` is the object to pass to it, and it conforms to that tool's `input_schema`. `id` is unique to that one block, for example `toolu_01A09q90qw90lq917835lq9`.

The reply copies the `id` into `tool_use_id`:

```json
{
  "type": "tool_result",
  "tool_use_id": "toolu_01A09q90qw90lq917835lq9",
  "content": "4 bikes available"
}
```

Keying the table by `id` keeps both stations' answers, each attached to the call that asked for it.